After a restaurant manager signs in again to the chat workspace used by a shift-scheduling agent, the backend holds a new OAuth access token and refresh token. The developer's first attempt, saving them as a second login for the same server, came back with a 409.

The fix in Claude Managed Agents (beta, header `managed-agents-2026-04-01`) is to rotate the existing credential. A vault, the per-user collection of credentials, allows one active credential per `mcp_server_url`, and its secret values can be updated in place. For an `mcp_oauth` credential in Python:

```python
client.beta.vaults.credentials.update(
    credential.id,
    vault_id=vault.id,
    auth={
        "type": "mcp_oauth",
        "access_token": "xoxp-new-...",
        "expires_at": "2099-12-31T23:59:59Z",
        "refresh": {"refresh_token": "xoxe-1-new-..."},
    },
)
```

The new refresh token is nested under `refresh`. Running sessions pick up the change without a restart, since credentials are re-resolved periodically. This call cannot alter `mcp_server_url`, `token_endpoint` or `client_id`, which are locked after creation.